**Q: My SSH session in the Claude Code Desktop app says "Claude no longer has the earlier messages". I assume the session is dead and I have to set up a whole new one?**

There's no need to set anything up again. When an SSH session in the Claude Code Desktop app shows `Claude no longer has the earlier messages`, you have two ways forward, and they lead to the same place. You can select **Start fresh**, or you can type your next message and send it, which also starts fresh.

Sending a message does not bring the old conversation back. Claude begins without the earlier messages in both cases, so write that next message with whatever background Claude needs for the task.